As code output per engineer at Anthropic rose significantly, reviewing that code became the bottleneck, and the team built a remedy for itself first. On a newly opened pull request, Claude can send out several agents and split the work by concern: one for logic errors, one for security issues, one for performance regressions. Their findings appear as inline comments on the PR. In Claude Code these are called code review agents.